Noor reports adoption numbers each month from the Claude Code metrics in Claude Console. This month the figures dropped, though staff say they run as many tasks and chats in Claude Desktop's Claude tab as before.

Her organization uses the Claude API, and an admin saved this in the JSON on the Enterprise Admin Console's **Claude Code** page:

```json
{
  "env": {"DISABLE_TELEMETRY": "1"}
}
```

Tasks and chats in the Claude tab follow only the fields on the **Desktop 3P** pages and, in Claude Desktop 20.24353.0 or later, some `env` variables that reduce telemetry to Anthropic. With the Claude API and `DISABLE_TELEMETRY` set to `1`, the Claude Code metrics in Claude Console leave out new tasks and chats. That accounts for Noor's gap on updated computers.

Product analytics have their own control. To stop them, an admin turns on the **Block nonessential telemetry** switch on the **Telemetry & updates** page.